**Matching answers and operation counts to the standard**

A lesson on one-step equations should finish with a one-step equation, and each answer given in a key should be what the problem really yields. The prescribed way to confirm both points is to work the problems, covering the exit ticket (the lesson's closing item) as well as all answer keys. That instruction to Claude appears in the exit ticket guidance for math in Anthropic's `k12-lesson-plan-creation` skill.